Compared with prior models, Claude Fable 5 is quicker to hand work to parallel helper agents, so developers should make frequent use of them and say explicitly when delegating is suitable. How long those helpers persist matters as well. One that retains its context from subtask to subtask benefits from cache reads, which save cost and time, and the run avoids being held up by its slowest helper. Helpers kept this way are called long-lived subagents.